**How to move from audit log downloads to the Claude Compliance API**

Many organizations start with the audit log export in claude.ai. An owner or primary owner opens Organization settings, goes to the Data and privacy page, and downloads organization events as a CSV. That feature is separate from the Compliance API and much narrower: it looks back only over a capped window, offers no format beyond the CSV download, and exposes no chat, file, or project content. For continuing programmatic use, the Compliance API is the one to standardize on. These steps apply to organizations that authenticate with keys.

1. **Enable the Compliance API** for your organization.
2. **Create a key.** The choice is between a Compliance Access Key with scoped permissions and an Admin API key. Either type can retrieve, filter, and paginate the shared Activity Feed at `GET /v1/compliance/activities` when it has the `read:compliance_activities` scope.
3. **Add content access if you need it.** In a Claude Enterprise organization, a Compliance Access Key lets you read claude.ai chat content, files, and project attachments. It also lets you delete chats, files, and projects on demand. An Admin API key does not cover these operations.
4. **Pull directory context.** For Claude Enterprise, the API enumerates linked organizations, members, roles, and directory groups, and reads the effective settings of each organization.
5. **Connect your security tooling.** Changes on the Security posture page can be brought into your SIEM (security information and event management system) and other security tools.